The data sharing example text in `FDA-Clinical-Protocol-Template.md`, from Anthropic's clinical-trial-protocol skill, makes three commitments on a trial's behalf. The trial will be registered at ClinicalTrials.gov and its results information will be submitted there. Every attempt will be made to publish results in peer-reviewed journals. Study data may be requested "x years after the completion of the primary endpoint" by contacting a person, awardee institution or data repository that the author specifies.